**Q: Which header fields must I supply on a claude-for-manufacturing geometry estimate? The part is new and has no number.**

Six header fields are required:

- `contract_version`, an integer.
- `site`, a string.
- `inquiry_ref`, which is the intake form's `rfq_reference`, or the inquiry's own reference where the customer gave none.
- `line_no`, the intake form line being estimated, with one estimate per line.
- `geometry_path`, one of `C2`, `C1`, `B`, `A` or `none`.
- `drawing_revision_priced_to`, the drawing revision the features were read from, null only where there is no drawing.

The missing part number is allowed for. `part_number` / `part_number_verbatim` is null on a new part that has no number yet.